**Which login to hand over**

A small game studio wants its designers to ask Claude about player retention tables in BigQuery. Dario, who runs the studio's cloud setup, wonders whether to reuse the identity behind the nightly reporting script or to offer his own Google login.

Neither is the way to set up the BigQuery connector in Claude Tag, the product that lets people mention `@Claude` in channels. Claude connects with a credential of its own. Dario creates a dedicated service account for the agent, and he creates it in the Google Cloud project that holds the BigQuery data. He then creates a JSON key for that service account. Google covers both steps at `https://cloud.google.com/iam/docs/service-accounts-create` and `https://cloud.google.com/iam/docs/keys-create-delete`. The JSON key file is what he later pastes into the connector's form, and the account also needs role grants before Claude can query anything.